The AI Contribution Policy of the Model Context Protocol (MCP) project lists five things that an AI-assisted contribution should include:

- **Clear disclosure of AI use**: transparency about using AI and the degree of that use.
- **Human understanding**: the author personally understands what the changes do.
- **Clear rationale**: the author can explain why the change is needed and how it fits MCP goals.
- **Concrete evidence**: where applicable, test cases, scenarios or examples that demonstrate the improvement.
- **Your own analysis**: what the author tested and is unsure about, in their own words.